Who created a Claude Enterprise group determines what the Admin API may do with it. When an identity provider provisioned the group, the provider remains its owner: reads succeed, while renaming it, deleting it or altering who belongs to it gets a 400. When the enterprise built the group in claude.ai organization settings or through the API, every group endpoint is supported. A cleanup script can tell the two apart by checking for `source_type: "scim"` versus `source_type: "direct"`.